Developer API keys cover the case that Workload Identity Federation (WIF) can't. WIF supplies short-lived Claude API tokens, but it needs an identity provider, a service such as GitHub Actions, AWS, Google Cloud, or Kubernetes that gives the workload a signed token describing it. When the host provides no token of that kind, the code should authenticate with a Developer API key, a secret that you create and send with every request to the APIs that call Claude.